Telling an interrupted turn apart from one that finished normally became a field lookup in version 0.2.126 of the Claude Agent SDK for Python. A turn cancelled with `ClaudeSDKClient.interrupt()` ends with `"aborted_streaming"` or `"aborted_tools"`, while other endings carry values such as `"completed"` or `"max_turns"`; that list is not exhaustive. The value sits in `terminal_reason` on `ResultMessage`, the Python counterpart of the TypeScript SDK's `SDKResultMessage.terminal_reason`.

```python
def report(result: ResultMessage) -> None:
    if result.terminal_reason == "max_turns":
        print("query loop ended: max_turns")
```